**The customer-support breakout: a tier-1 agent that resolves or escalates**

Anthropic's agent-sdk-workshop repository includes a breakout exercise on customer support. The goal is a tier-1 support agent, meaning the first line of help that a customer reaches. This agent triages incoming tickets, searches a knowledge base, and then either resolves each ticket or escalates it. The exercise asks for good judgment about which of those two paths a ticket deserves.

The breakout is launched from the root of the repository:

```bash
./workshop breakout customer-support
```

The agent works against mock data with three parts: a knowledge base holding documented fixes, customer records that list each customer's plan tier and history, and the complete thread for every ticket.

Four tickets are open in the queue, and each represents a different support archetype:

| Ticket | Archetype | What to expect |
|---|---|---|
| T-1047 | Known issue | A documented workaround exists, so it should be resolvable |
| T-1048 | Enterprise SSO (single sign-on) problem | Probably a common misconfiguration, but the customer is a churn risk |
| T-1049 | Simple self-serve question | Should take 30 seconds |
| T-1050 | Angry billing complaint | Looks like a duplicate charge but might not be one |

Two of these tickets are straightforward. T-1047 has its workaround already written down, and T-1049 is quick by design. The other two carry a complication. With T-1048, the likely technical cause is ordinary, yet the customer may leave. With T-1050, the customer's description of the problem may be wrong, so the complaint alone is not enough to decide what to do.